**Worked example: verifying a macOS build with Claude Code computer use**

A developer on a Max plan has changed the preferences window of a menu bar app and wants the change compiled and checked in one pass. Computer use, which lets Claude see the screen and operate apps from the Claude Code CLI, is enabled as `computer-use` in `/mcp`. The feature requires macOS 14 or later and an interactive session; Pro and Ultra plans have it too, and Team and Enterprise have it in public beta (v2.1.336 or later, turned on by an Owner).

The prompt:

```text
Build the MenuBarStats target, launch it, open the preferences window,
and verify the interval slider updates the label. Screenshot the
preferences window when you're done.
```

On first use, a prompt asks for the Accessibility and Screen Recording permissions. The developer grants both, but the prompt shows up again. Since macOS may need a restart of Claude Code after Screen Recording is granted, the developer quits it completely and starts a new session. Had that failed, the next check would be that the terminal app is listed and enabled in **System Settings > Privacy & Security > Screen Recording**.

With the prompt resent and the app approved, Claude runs `xcodebuild`, launches the app, interacts with the UI and reports its findings. The same pattern works for iOS apps.

This Mac runs macOS 15 with Claude Code v2.1.340, the minimum versions for background work, so the developer carries on using it in the meantime. Below either version, Claude would take full control of the screen.

To halt the run, the developer presses `Esc` in the terminal, followed by `Ctrl+C` there if Claude keeps working. Under full control, `Esc` in an approved app is another option.